Better spatial accuracy, fewer near misses and greater robustness to heavy downscaling of large screenshots, including 4K+ captures, went to one model in Anthropic's internal comparison of computer use clicking. Stronger reasoning went to the other. According to the computer and browser use best-practices guide Anthropic published on May 13, 2026, the model that tended to click more precisely was Claude Sonnet 4.6, and the stronger reasoner was Claude Opus 4.6.